# Diagnosis: a Java service misses the region that a Ruby script finds

**Situation.** Two programs on one host call Claude in Amazon Bedrock through the `bedrock-mantle` endpoint. Neither passes a region in code, and the host exports only `AWS_DEFAULT_REGION`. The Ruby script picks up that region. The Java service does not.

**Check the dependencies.** The Ruby project was set up with `bundle add anthropic` and `bundle add aws-sdk-core`. Java needs two artifacts, added through Gradle or Maven. In Gradle:

```kotlin
implementation("com.anthropic:anthropic-java:3.27.0")
implementation("com.anthropic:anthropic-java-bedrock:3.27.0")
```

The other two-dependency setups are `composer require anthropic-ai/sdk aws/aws-sdk-php` for PHP, and `cargo add anthropic --features bedrock` with `cargo add tokio --features macros,rt-multi-thread` for Rust.

**Cause.** A region normally comes from an argument at client creation or from `AWS_REGION`. Lacking both, each Anthropic SDK other than Java falls back to `AWS_DEFAULT_REGION`, which explains the Ruby result. The Java SDK has a further condition: it ignores the environment unless the code calls `BedrockMantleBackend.fromEnv()`.

**Fix.** Set `AWS_REGION` on the host and build the Java client from the environment:

```java
AnthropicClient client = AnthropicOkHttpClient.builder()
    .backend(BedrockMantleBackend.fromEnv())
    .build();
```

Passing the region when creating the client is the other option.

**If Java later reports a region nobody exported.** `fromEnv()` uses the default AWS Region provider chain. Besides the environment, that chain checks the AWS config file and EC2 instance metadata, so inspect those two places.